A team copies a `thinking` configuration from one service into another, forgets the request headers, and receives HTTP 400 from the Claude API: `block_binding: Extra inputs are not permitted`. The copied `thinking.block_binding` field is a beta feature, and its beta header was left behind. What to do next depends on the platform. If the controls beta is available there, the team adds `thinking-binding-controls-2026-08-01` to the `anthropic-beta` header. If it is unavailable, `block_binding` comes out of the request, and the team uses strip-and-retry, stripping thinking blocks from the conversation and sending it again.